**System messages carry your own new instructions**

A system message is an entry in `messages` with `role: "system"`, distinct from the `system` parameter. On Claude models with preserved thinking, such as Claude Haiku 5.5, appending one is how you give Claude additional instructions during a conversation without failing the prefix check on thinking blocks. `system` itself stays as it was. The technique is for instructions of your own; text that other people can edit is an exception and is handled in a different way.